# Hook spans and content attributes in Claude Code traces

Claude Code can export distributed traces through OpenTelemetry as a beta feature. A more verbose mode, detailed beta tracing, becomes active when both `ENABLE_BETA_TRACING_DETAILED=1` and `BETA_TRACING_ENDPOINT` are set. The pair works in the shell, user settings, or managed settings, is ignored in project and local settings, and changes where logs and traces go. Interactive CLI sessions also need an allowlisted organization, while Agent SDK and non-interactive `-p` sessions do not. Export volume is high, so the mode is for debugging rather than production.

The `claude_code.hook` span exists only in this mode. It names the event type in `hook_event` (such as `PreToolUse`) and the full hook name in `hook_name` (such as `PreToolUse:Write`). `num_hooks` counts the matching hook commands executed, and `duration_ms` is the wall-clock time of all of them.

Four counters record how those hooks ended:

| Attribute | Hooks counted |
| - | - |
| `num_success` | Completed successfully |
| `num_blocking` | Returned a blocking decision |
| `num_non_blocking_error` | Failed without blocking |
| `num_cancelled` | Cancelled before completion |

The hook configuration, serialized as JSON in `hook_definitions`, requires `OTEL_LOG_TOOL_DETAILS`.

Detailed tracing is also the only mode that emits the content-bearing attributes `new_context`, `system_reminders`, `system_prompt_preview`, `user_system_prompt`, `tool_input`, and `response.model_output`. Each one needs a gating variable as well, none belongs to the stable span schema, and values over the content limit (60 KB by default) are truncated. The `claude_code.tool` span shows how gates split: `tool_input`, the call's serialized input, needs `OTEL_LOG_TOOL_DETAILS`, but `new_context`, the call's result, needs `OTEL_LOG_TOOL_CONTENT`.